Ordering differs between the two TypeScript client loops for custom tools in Claude Managed Agents (beta sessions API), and carrying the habit from one to the other causes an early exit. With the simple streaming loop, you open the event stream and then send the user's input. The reference custom tool loop begins by checking the session's history, and a finished last turn makes it end immediately. For that loop, send the `user.message` event first and start the loop afterward.